Sofia maintains an MCP server for a print shop. An older client asks for live job updates without ever saying that it understands background jobs, and her server quietly ignores the request.

Silence breaks the MCP Tasks Extension (SEP-2663, created 2026-04-27, Final). When a client requests task status notifications but has not declared the `io.modelcontextprotocol/tasks` extension capability, the server MUST return a JSON-RPC error that specifies the missing capabilities. The SEP's example uses code `-32021`, named MISSING_REQUIRED_CLIENT_CAPABILITY:

```json
{
  "jsonrpc": "2.0",
  "id": 12,
  "error": {
    "code": -32021,
    "message": "Missing required client capability",
    "data": {
      "requiredCapabilities": {
        "extensions": { "io.modelcontextprotocol/tasks": {} }
      }
    }
  }
}
```

The message text is non-normative, so Sofia may word it differently. The `data.requiredCapabilities` object names the capability that the client lacks. For changes made after finalization, the current MCP specification applies.